**`import httpx2`? I expected `httpx`. Is that a typo in the Claude base64 image snippet, and what does the long one-liner do?**

The name is as written: Anthropic's Python pattern for the Messages API imports `base64` and `httpx2`.

```python
import base64
import httpx2

image_url = "https://platform.claude.com/docs/images/vision-example.jpg"
image_data = base64.standard_b64encode(httpx2.get(image_url).content).decode("utf-8")

image_block = {
    "type": "image",
    "source": {"type": "base64", "media_type": "image/jpeg", "data": image_data},
}
```

Read the long line from the inside out. `httpx2.get(image_url).content` downloads the picture, `base64.standard_b64encode` encodes it, and `.decode("utf-8")` turns the result into a string. That string becomes `data` in a `base64` source, next to a `media_type` of `image/jpeg` for this JPEG file. Put `image_block` in the `content` list of the user message that you send to Claude.